**Q: Which transports can Claude Desktop on 3P use for OpenTelemetry export? I assume that picking gRPC moves all the traffic to gRPC.**

The `otlpProtocol` key ("OTLP protocol", enum, since version 1.2581.0) sets the transport protocol for the OpenTelemetry exporters in Claude Desktop on 3P (third-party deployments). It accepts three values: `http/protobuf`, which is the default, `http/json` and `grpc`.

Your assumption doesn't hold. Even with `grpc`, some exports, such as the app's own events, still travel over HTTP to the same endpoint, the address in `otlpEndpoint`. For that reason `grpc` suits only a collector that also accepts OTLP/HTTP at that address.